The macOS Reference Map, a file in the partner-built Zoom plugin for Claude, lists seven key entry points into the API reference for the Zoom Meeting SDK for macOS. Five are single pages: `annotated.md`, `classes.md`, `files.md`, `hierarchy.md` and `pages.md`. The other two are written with a wildcard and stand for groups of pages: `functions*` and `globals*`.